# Glossary: credential terms for Claude API version 2026-10-21

These entries apply to the Anthropic C# SDK v13, Go SDK v2 and Java SDK v3, which use Claude API version `2026-10-21`.

**Credential.** The one thing that an SDK client authenticates with. An API key and an authentication token now share a header, which leaves room for a single credential per client. A client in C# v12, Go v1 or Java v2 that held a key and a token sent both, each in a header of its own.

**Credential setting (C#).** One of `ApiKey`, `AuthToken` or `ClientOptions.Credentials`. Only one may hold a value. `null` is not a value for this rule, so to swap the credential in `ClientOptions` that you built yourself, set the old property to `null` before you assign the new one.

**Credential setting (Java).** One of `apiKey`, `authToken` or `configurationProvider`, on the builders of `AnthropicOkHttpClient`, `AnthropicOkHttpClientAsync` and `AnthropicBackend`. Neither `null` nor an empty `Optional` counts as setting one.

**Credential option (Go).** One of five: `option.WithAPIKey`, `option.WithAuthToken`, `option.WithConfig`, `option.WithProfile` and `option.WithFederationTokenProvider`. In v1, `anthropic.NewClient(option.WithAPIKey(apiKey), option.WithProfile("work"))` sent the key and logged a warning. In v2, all requests from that client fail. The fix is to pass one option:

```go
client := anthropic.NewClient(option.WithAPIKey(apiKey))
```

**Lookup order.** The sequence that applies when code passes no credential. The C# client, the Go client and Java's `fromEnv()` method stop at the first match:

1. `ANTHROPIC_API_KEY`
2. `ANTHROPIC_AUTH_TOKEN`
3. `ANTHROPIC_PROFILE`
4. the workload identity federation variables
5. the active profile on disk

Go v1 already used this order.